**Should I run all my Claude Tag data questions through one long thread, or split them up? And do follow-ups have to restate everything?**

Split them, with one thread per task. Claude Tag handles a thread as a single continuing conversation in which every reply builds on the one before. That is why follow-ups can be brief: after Claude posts a signups chart, a short reply asking for a different time period is enough, with no need to repeat the metric. When you move on to a separate task, give it a thread of its own.